An engineer comparing deployment targets for a Claude application with a long reusable prompt will find the same support level on seven of them. On the AWS side there are Amazon Bedrock, Amazon Bedrock (bedrock-runtime) and Claude Platform on AWS. Google Cloud has two, Claude Models on Google Cloud in its Anthropic managed and Google managed forms. Microsoft Foundry and the Claude API complete the set. Prompt caching is stable on all seven.